**People missing from a per-user Claude Tag report built on `cost_report`**

*Our script has always used `cost_report`, and I thought it returned everything. We're a big org, and some Slack users who use Claude Tag never show up. No errors either.*

The `/v1/organizations/analytics/cost_report` endpoint doesn't return everything. It keeps only the top 100 combinations in each time bucket and gives no warning about the rest, so it can drop people at larger organizations. For per-user Claude Tag spend, switch to `/v1/organizations/analytics/cost` and group by `claude_tag_user_id`. That cost endpoint belongs to the Usage and Cost Analytics API, available on Claude Enterprise plans. It is in beta, so add the `anthropic-beta: analytics-usage-cost-2026-08-24` header to every request.